The wage-hour-qa skill in Anthropic's claude-for-legal employment-legal plugin answers conversationally, as Q&A rather than a memo, using this template ("footprint" means the jurisdictions where the employer has employees):

```
**[Jurisdiction]:** [The researched rule, one paragraph, with pinpoint cite
and currency note.]

[If close call or shifting law: the flag.]

[If the answer differs in other footprint jurisdictions: one line noting that,
and whether the differences are material.]
```

Each answer applies only to the jurisdiction identified, since wage-hour rules, exemption thresholds and final-pay timing vary materially by state and country, and many index or change year over year.